**Our production ticket classifier raises an exception when Claude refuses. Should the evaluation script do the same?**

Handle it differently there. During an evaluation, count a declined request as a wrong classification, so that one refusal doesn't stop the run. The Claude API marks a declined request with `stop_reason` equal to `"refusal"`. In a Python evaluation function that normally returns `summary, intent, correct, usage`, the check on the response `message` looks like this:

```python
usage = message.usage
if message.stop_reason == "refusal":
    return "", "", False, usage
```

Summary and intent come back as empty strings, and `False` records the ticket as incorrectly classified. The return value keeps its usual four-part shape, so the remaining test cases proceed. Raising an error belongs in the deployed version of the classifier.